**Q: A server's MCP sampling request names a model. I thought that meant my client is obligated to use exactly that one?**

It isn't obligated. What the server sends are hints, which are advisory, and the client makes the final model selection. MCP version `2026-07-28` does say clients SHOULD respect model preference hints, so discarding them by default departs from the recommendation.

```json
{
  "hints": [
    { "name": "claude-3-sonnet" },
    { "name": "claude" }
  ]
}
```

Hints are substrings matched against model names and evaluated in order of preference. Here the server prefers Sonnet-class models and falls back to any Claude model. A client MAY map a hint to an equivalent model from another provider.

Sampling, the feature for requesting LLM completions through a client, is deprecated as of `2026-07-28`.